Does an email address on a Claude Compliance API activity show that its owner did the thing? Not in every case. Anthropic runs some processes on behalf of users, and the Activity Feed can attribute those to the user, where one might expect `system_actor`. Otherwise the attribution means that a signed-in claude.ai or Claude Console user acted. Either situation can produce the actor type `user_actor`, whose key fields are `email_address`, `user_id`, `ip_address` and `user_agent`.